A `research-assistant` subagent illustrates context isolation in the Claude Agent SDK. A subagent is a separate agent instance with its own conversation, so this one can explore dozens of files while none of their content accumulates in the main conversation. Once it finishes, the parent agent receives a concise summary as the subagent's final message, not every file that was read during the research.